**Q: Do developers actually like the comments cubic's AI leaves on their code, or do they mostly find them annoying?**

The reported reception was strongly positive. Anthropic's customer case study on cubic, a code review platform that uses Claude, stated that 98% of the AI-generated review comments received positive developer feedback. It listed that number among three key results with Claude. The other two were a first review delivered in 2 minutes instead of 2 hours, and teams shipping code 28% faster after two weeks of use. The 98% is a share of comments, measured by how developers responded to them.